**A job I thought was finished has started up again, and I'd already archived its Claude project. Can I bring it back, or do I need to rebuild it?**

There's no need to rebuild. You can make an archived Claude project active again by unarchiving it, in either of two ways.

From the archived projects tab on the Projects page (claude.ai/projects), locate the project, click the three dots ("...") in the upper right corner, and select "Unarchive" from the menu.

Alternatively, navigate to the archived project itself, click the three dots in the upper right corner, and confirm that you want to unarchive it.

Members, permission levels, and project knowledge come back exactly as they were.